**What does Claude Code do with my half-answered question when the timeout runs out?**

*I set `askUserQuestionTimeout`. If I ticked an option and then got distracted, is that choice thrown away?*

It is kept. `askUserQuestionTimeout` is the Claude Code setting that lets a multiple-choice question from the `AskUserQuestion` tool close after a period without input. When that period passes, the dialog shuts by itself and submits whatever options you had selected so far. Claude is also told that you may be away from your keyboard, so it continues using its own judgment and can ask again later. This auto-close never happens for questions asked in a background session, in screen reader mode, or while the session is connected to Remote Control.